**Finding an error class in `@anthropic-ai/sdk`**

Locating an error class in the Anthropic SDK for TypeScript depends on what the class stands for. If it stands for an error code, which applies only where the API spec declares such codes, it sits in the resource file holding its details type and is a subclass of the class for its status. If it stands for an HTTP status, the repository's CLAUDE.md points to `src/core/error.ts`.